**Some of a Claude Tag Bundle's GitHub access doesn't show up when I read its repositories. Won't I destroy that hidden access when I replace the lists?**

Generally not. Update Bundle Repositories (`POST /v1/organizations/claude_tag/bundles/{bundle_id}/repositories`) in Anthropic's beta organization API leaves access that a read does not return as it is. A read omits access to a personal account's repositories and access that Claude's GitHub App cannot use now.

There is one exception. Adding an `owner/*` entry removes access to a repository that Claude's GitHub App no longer reaches in that GitHub organization.